**I see `browser-intake-us5-datadoghq.com` in our proxy logs from a Claude Code machine. It says "browser", but this is the CLI. What is it, and can I block it?**

That host receives Claude Code's operational error reports. The CLI sends them only when two conditions hold: it is using the Anthropic API directly, and a server-side rollout gate has enabled the reports. A machine that misses either condition sends nothing there.

The host is optional on the Claude Code network allowlist, so you can leave it off. To stop the reports in the client, set either `DISABLE_ERROR_REPORTING` or `DISABLE_TELEMETRY`. Put the variable in place before launching Claude Code, because variables exported in the shell are read once at startup and a running session doesn't pick up later changes.